A homemade cost estimate for a car-manual Q&A bot never matches the bill, because it prices every prompt token the same. The bot uses prompt caching on the Claude API, where cached tokens have their own rates. Cache writes are billed at 1.25x the input rate for the 5-minute cache duration and at 2x for the 1-hour duration. Writing 10,000 tokens therefore costs as much as 12,500 regular input tokens in the first case and 20,000 in the second. Cache reads cost a fraction of base input, and that fraction differs by model, so no single figure fits all models. The estimate needs separate lines for regular input, cache writes, cache reads and output, with values taken from the pricing page.